**Eligibility is tied to a URL path, right? Which one?**

*I've worked with enough APIs to expect data-handling statuses to name specific endpoints. For Claude's `search_result` blocks, what is named?*

A single endpoint is named: `/v1/messages` with a `search_results` source. That is the Messages API route, where you pass `search_result` content blocks (your own retrieved text, labeled with a source and title so Claude can cite it) either in a tool result or directly in a user message. The status attached to that endpoint has two parts. Search results are HIPAA eligible, and they are eligible for zero data retention, with restrictions that apply to Covered Models. No other endpoint appears as applicable for this feature's data handling.